**Worked example: taking action in ShipHero from Claude**

Consider a warehouse manager who wants to act on ShipHero operations from Claude as well as check on them. The manager uses ShipHero MCP, a plugin from the Claude marketplace on claude.com that connects Claude to a user's ShipHero account for checking warehouse activity and taking action. In this example the manager has granted write access, which is optional and is the condition for every action below.

The day starts with orders. The manager asks Claude to create one order and update another, then to manage the holds and tags involved. Stock comes next, with requests to adjust inventory, move stock and build kits. Later the manager has Claude create a purchase order and process a return. The session ends with recording a shipment and adding a 3PL (third-party logistics) charge.

Together these requests cover the full set of write actions that the plugin's listing names: creating and updating orders, managing holds and tags, adjusting inventory, moving stock, building kits, creating purchase orders, processing returns, recording shipments and adding 3PL charges.

The listing does not name a separate tool for each of these actions. ShipHero MCP provides six tools in total: `shiphero_query_execute`, `shiphero_mutation_execute`, `shiphero_schema_search`, `shiphero_schema_describe`, `shiphero_schema_validate` and `shiphero_mcp_instructions`.